"Which module do I pull in?" asks a Go programmer at a parking-garage operator. He is writing a small service that turns gate-fault logs into readable notes for technicians, and the company bills its Claude usage through Google Cloud.

His team uses Claude Models on Google Cloud (Anthropic managed), where Anthropic runs the Claude API and Google Cloud handles access and billing. The Go SDK has a `googlecloud` package for it, under the `v2` module path:

```bash
go get github.com/anthropics/anthropic-sdk-go/v2/googlecloud
```

He creates the client by calling `googlecloud.NewClient()`. This client is in beta. It resolves his Google credentials and builds the base URL from the project, location, and workspace ID, so his service needs no URL-building code of its own. Go's name differs from `AnthropicGoogleCloud`, which is what the client is called in Python and TypeScript.